A product designer sketching the control bar for a music lesson app wonders what the sound button should say before a student has connected audio, when there is nothing to mute yet.

The Zoom plugin's complete `@zoom/videosdk-react` example swaps between two buttons. While `isCapturingAudio` is false, it shows "Join Audio", which calls `toggleCapture`. Otherwise it shows a button that calls `toggleMute`, with its label set by `isAudioMuted`. These four names come from the `useAudioState()` hook, and the camera pair comes from `useVideoState()`.

```tsx
const { isVideoOn, toggleVideo } = useVideoState();
const { isAudioMuted, isCapturingAudio, toggleMute, toggleCapture } = useAudioState();

{!isCapturingAudio ? (
  <button onClick={toggleCapture}>Join Audio</button>
) : (
  <button onClick={toggleMute}>
    {isAudioMuted ? '🔇 Unmute' : '🔊 Mute'}
  </button>
)}

<button onClick={() => toggleVideo()}>
  {isVideoOn ? '📹 Stop Video' : '📷 Start Video'}
</button>
```

The camera needs one button. It calls `toggleVideo()`, and `isVideoOn` decides whether it reads "Stop Video" or "Start Video".